Claude Haiku 5.5 has no server-side fallback, so a request that it declines is not passed to another model for you. If you want a second model such as `claude-sonnet-5-5` to try, your application has to make that call after seeing `stop_reason: "refusal"` in the Claude API response. The same approach suits any developer who needs custom logic in the retry. This technique, part of Claude Platform's refusals and fallback feature, is known as retrying a refused request on another model.